**The `/mcp` tool list in Claude Code 2.1.283**

`/mcp` is a Claude Code command that includes a list of the tools from MCP servers. In version 2.1.283, dated September 25, 2026, that tool list received three improvements. It displayed more tools at once, it scrolled with the page keys and the mouse, and it placed a warning icon on any tool that the user's organization had blocked.